**My Managed Agents session went six hours with no input from us and now needs reauthentication. Do I have to start a new one? (Claude Platform on AWS)**

No, you can carry on with the same session. Send it any user-role event and it continues. What you hit is a limit specific to Claude Platform on AWS, the Anthropic-operated service accessed through AWS: a Managed Agents session may run autonomously, that is, with no user events, for at most 6 hours before it needs reauthentication. The type of user-role event doesn't matter. If your jobs are expected to work unattended for longer than 6 hours, design your application so that it sends a user-role event to keep the session going.